An office manager at an accounting practice mentions that Claude, while working in a browser, offered her a one-time login code to approve, something she had not seen before. The practice's administrator, Hannah, checks whether the organization changed a setting. In the Claude Compliance API activity feed, read with `GET /v1/compliance/activities`, settings changes arrive as `ClaudeOrganizationSettingsUpdated` activities, each with an `updates` array. The entry Hannah needs has the type `browser_sign_in_code_lookup_enabled`. It tracks the setting that lets members have Claude find one-time sign-in codes and offer them for approval in its browsers.

```json
{"type": "browser_sign_in_code_lookup_enabled", "previous_value": false, "current_value": true}
```

`previous_value` is the state immediately before the change and `current_value` the state immediately after. Each one is optional and is a boolean or null.